Noor administers Slack for a property management firm. Staff have begun asking Claude in channels to work with their own calendars and email, and she wants to know two things: how far Claude can reach, and whose name ends up on the work.

These tasks use personal connectors, tools that members add to their own claude.ai accounts, through Claude Tag (Claude in Slack). The work runs with the requesting member's permissions and is recorded under that member's name. If a leasing agent asks Claude to check his calendar, Claude asks him before starting, reaches only what his account can reach, and records what it does as his. Routines and other work Claude starts on its own use the channel's access, never a member's connectors. On Team and Enterprise plans, an admin manages what Claude holds for review on the **Personal connectors** tab under **Claude's access** at `claude.ai/admin-settings/claude-tag`.